**Q: My backend is written in PHP. Is there a library for talking to Claude from it, or do I have to build the HTTP requests myself?**

There is a library. The Anthropic SDK for PHP provides access to the Claude API from PHP applications, so you call Claude through PHP classes and methods and don't have to assemble the requests by hand. You create an `Anthropic\Client` object with your API key, then send a message with `$client->messages->create(...)` and read the reply from the returned object.

To use it, your project needs PHP 8.1.0 or later and a PSR-18 HTTP client. You install it with Composer:

```sh
composer require "anthropic-ai/sdk:^1.25.0"
```